A brewery's fermentation monitor is written in Rust, and the brewer's nephew plans to hand-build signed HTTP requests so that Claude can comment on tank readings through the company's AWS account.

The Anthropic Rust SDK already has a client for Amazon Bedrock's `bedrock-runtime` endpoint, in the module `anthropic::platforms::bedrock`. He wraps the user turn in `MessageParam::user`, assembles the request with `MessageCreateParams::builder()`, and awaits `client.messages().create(params)` inside a Tokio async function:

```rust
use anthropic::{
    platforms::bedrock,
    types::messages::{MessageCreateParams, MessageParam},
};

#[tokio::main]
async fn main() -> anthropic::Result<()> {
    let client = bedrock::ClientBuilder::from_env()
        .region("us-west-2")
        .default_header("anthropic-version", "bedrock-2023-05-31")
        .build()?;

    let model = "global.anthropic.claude-opus-4-6-v1";
    let question = MessageParam::user("Hello, world");
    let params = MessageCreateParams::builder()
        .model(model)
        .max_tokens(256)
        .messages([question])
        .build();
    let message = client.messages().create(params).await?;
    Ok(())
}
```

The ID names Claude Opus 4.6 on the global endpoint. The `anthropic-version` header is required for models numbered 4.6 or lower.